The Claude Team plan for scientists follows the data training default for Team and Enterprise plans: Anthropic doesn't train its models on user data from these plans. There are two exceptions. If a user explicitly opts in, or if a user submits feedback, those conversations may be used to improve Anthropic's models or products.